**Q: What does a request to create a new Notion database look like, and what can I change about the database afterwards?**

Use `POST /databases`. The notion-api skill in anthropics/claude-tag-plugins, which targets Notion API version 2025-09-03, gives this body:

```
{parent:{page_id}, title, initial_data_source:{properties}}
```

The parent is a page, and the schema goes under `initial_data_source`, since a database is a container whose data sources own the schema and rows. One rule applies to `properties`: it must include exactly one property of type `title`.

Later changes to the container go through `PATCH /databases/{id}`, which updates `title`, `description`, `icon`, `is_inline` and `parent`.